# Worked example: reading a Get Bundle Repositories response

An administrator calls the Claude API's beta endpoint Get Bundle Repositories for a Claude Tag Bundle, which grants Claude access to GitHub repositories. The reply has status 200 and this body:

```json
{
  "bundle_id": "capp_011CZkZjLP1cWxj5EtMmdgbq",
  "read_only_repositories": [
    "acme/docs"
  ],
  "repositories": [
    "acme/api",
    "acme-labs/*"
  ],
  "type": "bundle_repositories"
}
```

*What kind of object is it?* It is a `BetaClaudeTagBundleRepositories` object, and all four of its fields are visible. The `type` field always holds `"bundle_repositories"`, `bundle_id` is a string, and the other two fields are arrays of strings.

*Does the Bundle grant write access to `acme/api`?* Yes. The entry has the `owner/repo` form and sits in `repositories`, the array for write access.

*What about `acme/docs`?* It is listed in `read_only_repositories`, so the access is read-only. If it had write access, it would appear in `repositories` alone.

*What does `acme-labs/*` cover?* The `owner/*` form means every repository that Claude's GitHub App reaches in the `acme-labs` GitHub organization. Since the entry is in `repositories`, those repositories have write access.

*How many repositories are writable?* The body does not settle this. The array has two entries, but one of them is a wildcard whose members are not named individually.

*Does the wildcard extend to `acme`?* No. The owners `acme` and `acme-labs` are different, and the `acme` entries name single repositories.

*How would a GitHub Enterprise repository look?* It would have `host/` in front, giving `host/owner/repo` or `host/owner/*`. None of the entries here has that prefix.